**Worked example: reclassifying a fine-tuned vendor tool with `/ai-inventory`**

An in-house lawyer uses the `/ai-inventory` skill from the ai-governance-legal plugin in Anthropic's claude-for-legal repository. Her EU AI Act inventory holds a record, `sys-001`, for a resume screening tool bought from a vendor and listed with the role of deployer. HR now reports that it has fine-tuned the tool on the company's own data.

She starts with `show sys-001`, which displays the full record. Since the role itself is in question, she runs `classify sys-001` rather than `edit sys-001`, which updates a single field. The `classify` argument runs the classification walk-through on an existing record and updates `role`, `role_basis`, `tier` and `tier_basis`.

The first step asks: "Who does what to this system?" Under the skill's tests, a deployer uses a system under its own authority, not for personal non-professional use. A provider develops a system, or has it developed, and places it on the EU market or puts it into service under its own name or trademark.

Fine-tuning triggers the skill's dual-role flag. Claude is instructed to raise it whenever a user describes a modification beyond configuration, because fine-tuning on one's own data, changing the intended purpose or rebranding may turn a deployer into a provider of the modified system. The warning is tagged `[verify against current AI Act text — Article 25, provider obligations and substantial modification]`.

Claude then writes the role with a one-sentence `role_basis`. That basis and the `tier_basis` carry `[verify against current AI Act text]`, and the lawyer owns the verification. After the write, Claude offers to walk through obligations in conversation, since the skill derives none from a table and treats the article mapping as complex and changing.